Round after round of revisions, with no clear direction: a secondhand bookshop's inventory agent kept reworking its CSV against a checklist whose main line was "data looks good."

The checklist is the likely cause. With outcomes in Claude Managed Agents (beta), the agent iterates until its work meets a rubric, hits `max_iterations` or is interrupted. A separate grader scores each rubric criterion independently, so vague criteria produce noisy loops. The fix is explicit, gradeable wording, such as "CSV has a numeric `price` column." In the Python SDK:

```python
RUBRIC_MD = """
- CSV has a numeric `price` column
- Every row has a non-empty `title`
- No two rows share a `sku`
"""
client.beta.sessions.events.send(
    session_id=session.id,
    events=[{
        "type": "user.define_outcome",
        "description": "Build an inventory CSV from the intake notes",
        "rubric": {"type": "text", "content": RUBRIC_MD},
    }],
)
```

Each line can now be judged without the others.